`expires_at` in an OAuth credentials file tells the Anthropic SDK when to look for a newer token. The file holds a Linked billing customer's access token inside an agent's sandbox, in the Claude Platform OAuth beta. During the last 2 minutes before `expires_at`, the SDK reads the file again. The Java SDK uses a shorter window and rereads it in the last 30 seconds.